**Questions about stopping and respawning Claude Code background sessions**

*I opened a session and saw "Session <id> was stopped while the respawn was in flight". What happened?*
The session's process wasn't running, so Claude Code began restarting it. During that restart, another Claude Code process stopped it, for example `claude stop` run in a different terminal. Claude Code leaves the session stopped. If the stop was yours, there is nothing more to do. Otherwise, open the row again in agent view or run `claude respawn <id>`.

*Can I cause that message by opening a session right after dispatching it?*
Not on v2.1.246 or later, where opening a session whose process is still starting waits for that process. Before v2.1.246, opening it at that moment could stop the session and produce the message.

*An unresponsive row is running a shell command. Will Claude Code restart it?*
No. A restart would run the command again, so Claude Code never does it for you. Use `Ctrl+X` in agent view or `claude stop <id>` to stop the row, and dispatch the command afresh when you want to rerun it.

*Does it matter where I run `claude respawn`?*
It matters when a session reports "No LLM gateway" and you exported your gateway variables, such as `ANTHROPIC_BASE_URL`, in a terminal. Respawn from a terminal that has those variables exported, after a `cd` to the folder named in the message. The session restarts from its saved conversation. If the supervisor wasn't started from a shell exporting that same gateway, the gateway won't reach the session. Restart the supervisor from that terminal first, then run `claude respawn <id>` again.